After asking Claude to refactor a function, a research software engineer named Ingrid gets a result she did not expect. The comment on her pull request shows a checklist and a final answer, but she wants to see what actually happened along the way so she can work out where things went differently.

For Claude Code Action, the GitHub action that runs Claude on pull requests and issues, the place to debug what Claude is doing is the GitHub Action log for Claude's run. That log holds the full execution trace. The pull request comment carries Claude's responses, such as progress updates and final results with checkboxes for task progress, while the trace of the execution is in the log. Ingrid finds the run that handled her request and reads through its log.